Priya, a business analyst at a utility, spent an hour answering questions about the rules found in an old metering system. Afterwards she opened the rules document and saw that nothing in it had changed. She worries that her corrections were lost.

They were stored elsewhere. The `modernize-review` command of the code-modernization plugin for Claude Code asks its questions in a pop-up and never edits `BUSINESS_RULES.md`. It keeps the answers separately, in two files under the system's analysis folder:

```
analysis/$system/RULE_REVIEWS.json
analysis/$system/RULE_REVIEWS.md
```

Here `$system` is the name of the system being reviewed. The JSON file holds the merged answers, and the Markdown file is written from it. Priya's corrections are in those two files, and the plan and the build read her answers.